**Q: I have hook scripts in my Claude Code project and I work in auto mode. If Claude edits one of those scripts, does auto mode just let that through?**

Auto mode checks the edit, at least for two kinds of hook. Claude Code 2.1.346, released on December 11, 2026, changed auto mode to check Claude's edits to scripts that your `PreToolUse` and `PermissionRequest` hooks run. Suppose your `PreToolUse` hook runs a shell script in your project and Claude tries to change that file: auto mode checks that edit. An edit to a script that a `PermissionRequest` hook runs gets the same treatment. Those two hook types are the ones that the change named.